**Why does `/mcp` list servers I never set up in Claude Code?**

*I only added two locally, yet there are more in the list. Where are these coming from?*

They're probably connectors. A connector is an MCP server attached to your claude.ai account instead of being configured in Claude Code. Once you sign in to Claude Code with that same account, its connectors show up in `/mcp` next to the servers you added locally. If you don't remember adding one on claude.ai either, your organization may be the reason: organizations can provision connectors and can also set per-tool controls on them.